**Q: We reach Claude through Google Cloud. Can we use fallback credit there, and is anything different about the token?**

Both Google Cloud offerings have it in beta: Claude Models on Google Cloud (Anthropic managed) and Claude Models on Google Cloud (Google managed). Fallback credit issues a token on a refusal so that a retry on another model pays cache read prices for previously cached tokens.

The Google managed offering has no workspaces, so the token is bound to your caller identity. Amazon Bedrock, bedrock-runtime included, binds the token the same way for the same reason. The remaining platforms with the beta are the Claude API, Claude Platform on AWS and Microsoft Foundry. The beta header value is `fallback-credit-2026-07-01`.